**Regex to validate the portal link before showing it?**

*After creating an enrollment link on the Claude API, I'd like to check that it matches `/enroll?enrollment_token=` and pull the token out for our logs. Any pattern you recommend?*

Leave the regex out. The response to `POST /v1/user_profiles/{id}/action_urls` looks like this:

```json
{
  "type": "user_profile_action_url",
  "url": "https://portal.anthropic.com/enroll?enrollment_token=...",
  "expires_at": "2026-03-15T11:00:00Z"
}
```

The format of `url` can change, so a pattern that matches today may reject a valid Verification Portal link later. Treat the value as an opaque string: pass it to the end customer exactly as returned, don't parse it, and never assemble one yourself. When you need another link, call the endpoint again.